Claude Code may display a plugin's install command a second time even though you supplied the hash from an earlier `--json` run. This happens when the command, the plugin or the marketplace catalog differs from what it was at display time, and an update pulled in by the same run's marketplace refresh is enough to cause it. The hash is tied to that exact set of three things, which limits the `sha256` given to `claude plugin install --accept-command` (v2.1.271 or later) to what was actually shown.